**Q: We've got biomarker data and several dose levels, and I'd love to dig around in them. What does Anthropic's clinical-trial-protocol skill count as exploratory analysis?**

Protocol Section 9.4.9 in the skill (anthropics/healthcare repository) lists six kinds:

1. exploratory endpoints
2. correlations between biomarkers and efficacy endpoints, using Pearson or Spearman correlation and scatter plots
3. post-hoc subgroup analyses of groups that were not pre-specified, clearly labeled as post-hoc
4. responder analyses
5. dose-response analyses for efficacy and safety, when there are multiple dose levels
6. longitudinal analyses, using mixed models for repeated measures or growth curves

Their purpose is to generate hypotheses for future studies. They are neither powered nor adjusted for multiplicity (running many tests), so results are interpreted with caution because of the risk of false positives.